No input can be sorted by how often it changes until someone knows it reaches the prompt. For that reason, work on Claude API prompt caching in an existing codebase begins with an inventory. The developer finds the code that builds `system`, `tools` and `messages` and follows each value that ends up in them. A single overlooked timestamp early in the prompt would invalidate everything after it. This first step is known as tracing the prompt assembly path.